# Briefing: the ruby-lsp plugin for Claude Code

**What it is.** Anthropic's claude-plugins-official repository on GitHub includes a plugin named ruby-lsp, kept in the folder `plugins/ruby-lsp`. Its README describes it as a "Ruby language server for Claude Code, providing code intelligence and analysis." The repository's top-level README describes the `/plugins` directory, where this folder sits, as holding internal plugins developed and maintained by Anthropic.

**Which files it covers.** Five file extensions are listed as supported:

- `.rb`
- `.rake`
- `.gemspec`
- `.ru`
- `.erb`

Support therefore goes beyond files ending in `.rb`. A project file named with `.rake`, `.gemspec`, `.ru` or `.erb` also falls within the plugin's stated range.

**What it needs.** Only one requirement is given, and it concerns the language version: Ruby 3.0 or later. Ruby 3.0 itself meets that minimum, and earlier releases fall below it.

**Where to read more.** For further information, the plugin's README names two places. The first is the Ruby LSP website at https://shopify.github.io/ruby-lsp/. The second is the GitHub repository Shopify/ruby-lsp, at https://github.com/Shopify/ruby-lsp. That repository is separate from anthropics/claude-plugins-official, which holds the Claude Code plugin's own folder and README.

**A general caution.** The top-level README of claude-plugins-official tells users to make sure they trust a plugin before installing, updating or using it.